**Why an in-memory set is not enough for deduplication**

Seeing a tool call listed in an idle event does not mean the call is new. In a Claude Managed Agents session created with async tools, the same call can be listed by more than one idle event, including after work on it has begun. A set held in process memory filters those repeats only until the client restarts. The lasting fix uses storage that survives the client: save the call's event ID ahead of starting it, and save its result ahead of sending it.